**Q: We're a little nervous about adding an AI to our Slack because we picture it commenting on everything. Is Claude Tag chatty?**

It is designed not to be. Anthropic says it built Claude Tag, its product for adding Claude to a Slack channel, to speak up only when doing so is useful. The company's stated view, from its August 13, 2026 article on the product, is that "An annoying agent is worse than an unhelpful one." In practice, Anthropic says, this means that in most channels and on most messages Claude says nothing. Staying silent is one of the four moves Claude Tag can choose, and it is the one used when nothing is called for.